**Q: I built a zoom tool for Claude that crops from the same downscaled image I sent in the request and returns the crop at its native size. That should be enough, shouldn't it?**

Two things need to change. Crop from the full-resolution original image, not from the downscaled copy. Then scale the crop up to the model's image budget, so that small elements get enough visual tokens to be read.

The Claude Cookbook zoom-tool recipe keeps both versions of each image. The pre-resized copy is what Claude sees, and its size defines the coordinate space. The original is what the tool cuts from. The recipe's Python crop helper receives both:

```python
return handle_zoom(originals[image_index], views[image_index].size, x1, y1, x2, y2)
```

In one example from the recipe, a 1325x233px region of the original came back magnified to 2576x453px.